The below-level fade pattern belongs to rule R7 of the science reference for Anthropic's `k12-lesson-differentiation` skill. It limits embedded scaffolds, meaning supports printed on a task, in four steps. The observation task gets up to 2 and is labeled "Structured." The representation task gets up to 1 ("Guided"). The CER (claim, evidence, reasoning) task gets 0–1 embedded scaffolds, with a frame at header level allowed, and is labeled "Productive struggle." The reflection prompt gets 0 ("Independent").